Diego has been keeping a spreadsheet of which hours in Claude Code went to the data team and which to the platform team, then emailing it to finance. His administrator tells him to stop: he is now in the `team-platform-and-data` group on the company's Claude apps gateway on AWS, whose policy allows both teams' model ids.

Each id maps to a Bedrock application inference profile tagged with one team, and AWS billing groups spend by that tag. Diego chooses the team when he starts a session, by passing the id of the team the work is for:

```bash
claude --model data-claude-opus-4-8
```

For platform work he starts with `--model platform-claude-opus-4-8` instead. He should always pass one of the ids, because a session started without `--model` runs Claude Code's default model, which the gateway refuses for developers pinned to team ids.